`example.com/blog` is a valid domain entry for only one of the two Claude Managed Agents web tools. `web_search` accepts the path suffix, while `web_fetch` rejects any domain that carries a path. A `web_search` suffix cannot contain spaces, `?`, `#`, `$`, `,`, `|`, `^` or `!`. The search provider matches it as a URL pattern, so plain hostnames are preferred.

```json
"configs": [
  { "type": "web_search", "name": "web_search", "enabled": true, "allowed_domains": ["example.com/blog"] },
  { "type": "web_fetch", "name": "web_fetch", "enabled": true, "allowed_domains": ["example.com"] }
]
```